Claude's reply discusses a spreadsheet of part numbers, but the user's message in the exported transcript shows no spreadsheet at all. A shipyard's developer, assembling repair histories, suspects his parser.

The parser may be fine. The transcript came from the Compliance API's remote session endpoints for Claude Enterprise, and the session is a `cowork_remote` one that a chat in the unified Claude experience continued in. User messages in such a session do not include attached files or long pasted text, and they usually give no indication that these exist.

The chat record lists them in its `files` field, so he retrieves the chat through the chat endpoints (Get chat messages), using the same key with `read:compliance_user_data`. He keeps the remote session too, because either record can hold content that the other does not.